**Is there a way to give Claude access to TomTom's map and traffic data? I couldn't tell if something official exists.**

Yes. The Claude marketplace lists a plugin called TomTom Maps, at claude.com/marketplace/plugins/tomtom-maps. Its listing sums up what it provides as "TomTom maps, routing, geocoding & traffic data," and the page has an "Add to Claude" link for adding the plugin to Claude. The listing calls the underlying component the TomTom Maps MCP Server and names the tools that it offers, such as tomtom-geocode for geocoding, tomtom-routing for routing and tomtom-traffic for traffic data.